Working alone on an internal assistant, a developer named Wen dreads writing her own code to move the pointer, type text, scroll a long list and report what is on the Mac's desktop. She asks whether these basics already exist somewhere in ready form.

MacOS-MCP, an open-source MCP server in the Claude marketplace that connects AI agents to macOS, ships them. Its feature "Rich Toolset for Desktop Automation" consists of pre-built tools in five areas: application control, mouse and keyboard input, scrolling, shell commands and desktop state capture. Wen's pointer movement and typing belong to mouse and keyboard input, her long list belongs to scrolling, and the report on the desktop belongs to desktop state capture. The tool names in the MacOS-MCP listing include App, Click, Move, Type, Scroll, Shell and Snapshot.